**Q: My prompt cache hits dropped after I began flipping Claude's reasoning mode from one Messages API request to the next. Related?**

Very likely. Changing the thinking type between requests makes cached messages miss, so keep the `type` in the `thinking` field steady across a conversation whose cache you want to hit. It is one of the changes that invalidate the prompt cache.

Thinking, the reasoning that Claude does before answering, affects context as well. It counts against the context window, and earlier thinking blocks stay in the conversation and count as input. Claude models differ in which earlier thinking blocks they keep, so check the behavior of the model that you call. Thinking block clearing frees the space those blocks take.